**First step of the C2 build: a new document**

The path C2 build in the rfq-to-quote skill of Claude for Manufacturing, which models a part from the customer's drawing, begins by creating a new Fusion document. That document is named for the inquiry, line, part and revision. Claude is told to create it even when the document currently open is empty, because the open document is the user's. The model is never built in a customer file or in an existing model.